Lua LSP, the Claude Code plugin that integrates the Lua Language Server, is used through ordinary requests. A user asks Claude to help with Lua code, and Claude draws on the language server for completions, error detection and navigation. The plugin's Claude marketplace listing gives two example prompts: "Find all references to this function" and "What's wrong with this Lua code?"